**Q: How do I give a Claude Managed Agents session access to a memory store from the command line?**

Pass a `--resource` flag to `ant beta:sessions create` with a JSON object whose `type` is `memory_store`. A memory store is a persistent, filesystem-like store that an agent can read from and write to across sessions, and the flag mounts it into the session's container. Anthropic's "Agents that remember" workshop (Code with Claude 2026, Workshop W3, in the anthropics/cwc-workshops repository) does this with the preview `ant` CLI. Here `$AGENT`, `$ENV` and `$MEM` hold the agent, environment and store IDs:

```bash
MEM_RESOURCE='{"type":"memory_store","memory_store_id":"'"$MEM"'","prompt":"Track which CwC sessions I have attended, resource links I mention, and anything I flag to follow up on.","access":"read_write"}'

ant beta:sessions create --agent "$AGENT" --environment-id "$ENV" \
  --title "Recall test (with memory)" \
  --resource "$MEM_RESOURCE" --format json
```